**Now that Claude Mythos 5.2 exists, is 5.1 dead? Where would I even check that?**

No. Claude Mythos 5.2 is the current Mythos model, but Claude Mythos 5.1 (`claude-mythos-5-1`) still has the status Active (verification required). The verification part means that only organizations verified through one of Anthropic's verification programs can use it.

To check where a model stands in its lifecycle, open the Claude Platform "Model deprecations" page at https://platform.claude.com/docs/en/about-claude/model-deprecations. It gives the lifecycle status of every Claude model, so restricted-access models like Claude Mythos 5.1 are covered there along with the rest of the lineup. The same page answers this question for any other Claude model that you depend on.